CMEK (customer-managed encryption keys) may not start immediately in a workspace that is already in use. On Claude Platform and Claude Platform on AWS, a key attached to such a workspace can need up to a day to take effect. Data written during that interval is not protected by your key. It stays under Anthropic's key, which is why Anthropic recommends a new workspace.